A second approval for Enterprise Frontier Safeguards (EFS), granted by Anthropic to a customer's own application, is independent of the eligibility mark that a platform on Claude Platform removes. Taking off the mark doesn't end that approval. As a result, the user profile field `programs.efs` (`Programs.Efs` in C# and Go) can hold on to its value or get it back later. With such a customer, EFS through the platform ends by moving their traffic off EFS.